**Q: My understanding is that Anthropic's procedure-coding skill makes Claude look up every service before settling on a code, even the obvious ones. Is that right?**

Yes. Step 2 of the procedure-coding skill in the anthropics/healthcare repository is titled "Find each code with the lookup tools," and its opening instruction is: "For every item on your abstracted list, search before you commit." The abstracted list comes from Step 1, where Claude reads the clinical note and records each distinct billable service performed at the encounter, such as the visit itself, a blood draw or an imaging study. HCPCS Level II items go through `search_codes`. CPT items go through `cpt_search_codes` when a CPT connector is available; without one, Claude is told to propose CPT codes marked as pending verification.